**Closed the tab at the end of a course**

Passing the last required quiz is the event that triggers a completion badge in Claude Academy, and issuance happens at that instant. Any request for feedback arrives afterward. A learner who shut the browser tab on the closing survey without sending it has lost nothing and can check Your learning for the badge. Earning it never depended on submitting the course's feedback form.